The Google Sheets plugin in the Claude marketplace has Claude work on the spreadsheets that the user links to. Two further actions depend on a second connection: finding a spreadsheet by its name and creating a new spreadsheet. For those, the plugin's listing tells the user to connect Google Drive as well.